**`Incompatible SSH server` and related messages in Claude Desktop**

`Incompatible SSH server` in Claude Desktop means that the SSH server or your key needs a different encryption method. The same meaning applies to `Ask <host>’s admin to update its SSH server`, `DSA keys not supported`, `Add a newer SSH key on <host>`, and a warning that Claude may stop connecting to a host. To learn which method to change, select **Details** in the warning or **View details** in the error. After making the matching change, quit Desktop and reopen it.